**Four kinds of tokens, each with its own rate**

Multiplying only plain input and output tokens by a price leaves part of a Claude eval's bill uncounted. Four kinds of tokens matter:

- Base input, charged at the model's listed input rate.
- Output, charged at the model's listed output rate.
- Tokens written to the cache, charged at 1.25× the input price.
- Tokens read from the cache, charged at a rate that depends on the model.

A complete estimate therefore puts a price on every field of `usage`.